Refresh settings for an MCP OAuth credential in a Claude Managed Agents vault cover the token endpoint URL, the OAuth client ID, the refresh token, the scope and the authentication for the token endpoint. In Go, the first three are written as bare strings, while a scope like "channels:read chat:write" needs `anthropic.String`. These fields form the beta struct `anthropic.BetaManagedAgentsMCPOAuthRefreshParams`, assigned to `Refresh` inside `anthropic.BetaManagedAgentsMCPOAuthCreateParams`. The variable `endpointAuth` below is an `anthropic.BetaManagedAgentsMCPOAuthRefreshParamsTokenEndpointAuthUnion`.

```go
Refresh: anthropic.BetaManagedAgentsMCPOAuthRefreshParams{
    TokenEndpoint:     "https://slack.com/api/oauth.v2.access",
    ClientID:          "1234567890.0987654321",
    RefreshToken:      "xoxe-1-...",
    Scope:             anthropic.String("channels:read chat:write"),
    TokenEndpointAuth: endpointAuth,
},
```